**Q: Can I just type a plain question into Slack, the way I'd ask a coworker, and have it dig through files as well as messages?**

Yes. Slack's AI-Powered Search, one of the Slack features enhanced by Anthropic's Claude models, lets users ask questions in natural language to find relevant information. The search covers all content, including conversations, threads, and files, so it is not limited to chat messages. Anthropic's customer case study on Slack says the search results locate relevant content and deliver clear, rapid results. It presents the feature as one of the ways Claude helps make organizational knowledge readily accessible in Slack.